Your request to create a Claude Managed Agents (beta) session came back with status 400, and it was meant to start graded work immediately. Check two things in the seed events. First, count the `user.define_outcome` events, which set a rubric-graded goal: two or more cause the failure. Second, confirm that the outcome event carries its `rubric` field, since a missing one causes the same failure. In both cases the create is refused as a whole. The place to fix it is the `initial_events` array of the create request.